**Recurring maintenance agenda: Helm install of a Claude Enterprise MCP tunnel with the setup token option**

Attendees: one cluster operator and one Owner or Primary Owner of the organization in claude.ai.

**1. Server certificate (operator).** With the setup token certificate option, this date lives in the install, and the task is to check that renewal runs. Confirm that an alert exists for failed Jobs of the `mcp-tunnel-cert-renew` CronJob, then print the expiry date:

```bash
kubectl -n mcp-tunnel get secret mcp-tunnel -o jsonpath='{.data.tls\.crt}' | base64 -d |
  openssl x509 -noout -enddate
```

**2. Certificate authority, or CA (Owner).** Open the tunnel's page through **Organization settings > Tunnels** at https://claude.ai/admin-settings/tunnels and read the expiry date of the CA that setup created. It has to be replaced before that date. The connect token's date is on the same page.

**3. Replacements in progress (both).** A tunnel holds more than one connect token and CA at a time, which allows old and new to overlap. For each replacement, the operator confirms that the new credential is deployed. Only then does the Owner choose **Revoke** from the old token's or CA's three-dot menu.

**4. Pending configuration (operator).** List any new route or setting waiting to ship. Each one is deployed by applying a change. If this Helm install must run at the tunnel client limit, change the rollout strategy.

**5. Retirements (both).** Name any tunnel that the team is retiring and assign someone to remove it.